**Pre-send checklist for `search_result` blocks**

Run through these checks before a request containing search results goes to the Claude API. A `search_result` block packages one piece of your own content so that Claude can cite it.

**Required fields**

- [ ] `type` is exactly `"search_result"`.
- [ ] `source` is a string that stays stable. A URL is one option, and an internal identifier such as `kb://article-1234` is equally valid.
- [ ] `title` is a string that describes the result.
- [ ] `content` is an array of text blocks. A bare string does not match the schema.

**Inside `content`**

- [ ] Every item has `type` set to `"text"`.
- [ ] Every `text` value is non-empty, so blank records are filtered out beforehand.
- [ ] No images or other media appear. The array supports text only.

**Optional fields**

- [ ] `citations` is `{"enabled": true}` if attribution is wanted. Omitting the object leaves citations off, which is the default.
- [ ] The citation setting is identical across all search results in the request.
- [ ] `cache_control` is present only where cache control settings are wanted, for example `{"type": "ephemeral"}`.

A block that passes every check, with both optional objects included, looks like this:

```json
{
  "type": "search_result",
  "source": "kb://article-1234",
  "title": "Resetting a Thermostat",
  "content": [
    {"type": "text", "text": "Hold the dial for ten seconds."},
    {"type": "text", "text": "The display restarts when the reset completes."}
  ],
  "citations": {"enabled": true},
  "cache_control": {"type": "ephemeral"}
}
```